**Administrative tasks in PHP and the releases that enabled them**

An administrator who needs to sign organization members out everywhere can do so from `anthropics/anthropic-sdk-php` 1.6.0, released 2026-11-05. Updating a workspace's rate limits through the Admin API became possible earlier, with 0.60.0 on 2026-10-20. Testing a telemetry destination relies on an endpoint that shipped in 0.58.0 on 2026-10-14, the release that brought telemetry destinations to the Admin API.